A language-tutoring startup runs lessons of forty or more exchanges through the Claude API. Its tests, however, send one student message and score one reply. Complaints arrive about things that happen late in a lesson, and the test scores show nothing wrong.

The mismatch is in interaction shape, an item in Anthropic's eval health checklist. Shape means the form of the exchange: single-turn (one message, one reply), long multi-turn, or agentic (the model working through steps with tools). A single-turn eval will not capture effects that only appear in long multi-turn or agentic settings. The reverse also holds, so a long-conversation eval can miss effects specific to single-turn use.

The startup should compare its cases with production lessons for shape as well as content, and build cases that run as long conversations. If single-turn cases remain, the report should state that divergence up front.